A personal trainer who runs his schedule from his phone's messaging app wonders whether automation tools will ever be aimed at someone like him and at everyday time management. Agemo, the company behind the Claude-powered CodeWords platform, has stated that aim. "We want to be known for making automation accessible to everyone," co-founder Aymeric Zhuo said in Anthropic's case study. "Everyone should be able to build an automation, whether from WhatsApp, for personal productivity, time management, or things related to work." Zhuo compared the goal to Lovable, which he said made website creation accessible so that everyone can build a website now, and added, "We want to do that for automation." He was describing Agemo's ambition for the future.